A Messages API call that starts returning a 400 error after an upgrade to Claude API version `2026-10-21`, no matter which Claude model it targets, may still be sending a removed parameter. That version drops three request parameters, and the presence of just one is enough to trigger the error. The names to look for are `temperature`, `top_p`, and `top_k`.